The `role` parameter of Create Invite (`POST /v1/organizations/invites`, a beta organization endpoint of the Claude API) sets the role for the invited user, and its accepted values depend on the organization type. Console and API organizations accept four values: `user`, `developer`, `billing`, and `claude_code_user`. The `admin` role cannot be assigned through the API.

```json
{
  "email": "user@example.com",
  "role": "developer"
}
```